Filling a large batch of PDF forms from CSV data, then checking that required fields are complete before the forms are submitted, is supported in Claude Desktop through a local plugin whose tools include `bulk_fill_from_csv` and `validate_pdf`. A further tool, `extract_to_csv`, serves the reverse need of getting structured data out of PDFs and into CSV. All three tools belong to PDF Tools, listed in the Claude marketplace.